**The `skill_id` path parameter of Get Skill**

`skill_id` is the only path parameter of Get Skill, a beta endpoint of the Claude API. It is a string, it holds the unique identifier for a skill, and it tells the endpoint which skill to return:

```
GET /v1/skills/{skill_id}
```

The format and length of skill IDs may change over time, so a client should not depend on either one staying as it is today.